Sign-in flows, session management and route protection are three parts of authentication work for which a developer may want current example code. One plugin in the Claude marketplace addresses all three. Its listing states that it supplies up-to-date SDK (software development kit) snippets and implementation patterns for those tasks. That plugin is Clerk, which brings Clerk authentication into an app by way of Claude.